A Linux meeting bot on Zoom's Meeting SDK should have more than one way to authenticate. It begins with an OBF token, falls back to a ZAK token, and ends with the password. Tokens expire, so the bot should also generate new ones before that happens. Both recommendations come from the partner-built Zoom plugin in anthropics/knowledge-work-plugins, where they are items of the resilient bot checklist that closes the Meeting SDK Linux scenarios guide.